A monitoring system can be silenced by the very change it should report: one write to a Claude organization's IP allowlist through the Admin API (beta) may drop the monitor's address. Treat a 403 on that system as a reason to alert. The record it watches lists every range added or removed by a request, and a Claude Console organization that lacks it can't tell who edited the list. That record is the Activity Feed, available after you set up the Compliance API.